An automation engineer at a law firm has a script that turns down requests for higher spending caps, and one run failed with HTTP 403. His error handler logged only the status number, which left him guessing. For the Claude API's Deny Spend Limit Increase Request endpoint (`POST /v1/organizations/spend_limit_increase_requests/{spend_limit_increase_request_id}/deny`), the response body can carry a specific code in `error.details.error_code`. The code specific to this endpoint is `sandbox_egress_restricted`, which comes with HTTP status 403. He should log that field alongside the status so he can tell whether this code caused the failure. His handler still needs a fallback branch, because the endpoint can also return the API's general HTTP errors, and denying an already `approved` request returns 400.